Exhibitor records for a trade show organizer are in Salesforce. The developer has two addresses, one for signing in and one that comes back in the sign-in response, and must decide which to register for Claude.

For an `oauth2_jwt_bearer` credential in the Claude Tag API (beta and limited to Claude Enterprise organizations), `allowed_hosts` lists the hosts that get the credential on Claude's requests. The sign-in address goes in `token_endpoint`. Its host can stay out of `allowed_hosts`, since Claude Tag makes that exchange, not Claude.

The second address is the one to list. When a token response includes an `instance_url`, as Salesforce's does, the access token goes only to that URL's host. The developer puts that exact host in `allowed_hosts`. Without the entry, no request from Claude gets the token.